**Questions and answers on science plan structure in `k12-lesson-plan-creation`**

*Does the plan's structure change with the grade band?*
It does not. Anthropic's `k12-lesson-plan-creation` skill (GitHub: anthropics/k12-teacher-skills) uses seven sections for science in all bands: At a glance, Three-dimensional learning targets, Unit storyline context, Vocabulary, Anticipated student ideas & misconceptions, Lesson sequence, and If you adapt this lesson.

*Can the learning targets be a single objective?*
The skill forbids merging them into one vague statement. Each of the three dimensions appears separately under its spelled-out name. The Science and Engineering Practice follows the pattern "Students will [practice verb] to [purpose]," the Disciplinary Core Idea follows "Students will understand that [specific content idea]," and the Crosscutting Concept follows "Students will apply [named concept] to [specific use]."

*What happens when the teacher never mentions the unit?*
The lesson is then written to stand alone. Its 2–3 sentences of storyline context link it by concept, as in "builds on what students know about living things; pairs naturally with cells whenever you teach them." Placement within a unit happens only when the teacher has stated it, because schools order topics differently and a guess based on the standards' canonical order suits only the schools that use it.

*Which words belong in the vocabulary list?*
The list covers terms the lesson introduces, each with a student-friendly definition. A word is included because a phase teaches it by anchoring it to something concrete. An untaught term on a student page signals a gap in the lesson itself.

*How many misconceptions does a plan anticipate?*
It includes up to 3, and each has three parts: *What students think*, *Why it persists* and *Teacher move*.